**Q: Need JSON that always matches my schema. Claude Opus 5.5. How?**

Use structured outputs: set `output_config.format` in the Claude API request and supply your JSON schema there. On current Claude models (Claude Opus 5.5, Claude Sonnet 5.5, Claude Fable 5.1 and Claude Haiku 5.5), structured outputs is the feature for responses guaranteed to match a JSON schema. Avoid assistant-message prefill, the older trick of ending the request with a partly written assistant message such as an opening `{`. Claude Opus 5.5 and the other current models answer such a request with a 400, and only the legacy Claude Haiku 4.5 still accepts it.